**Reducing risk when writing Claude Code hook commands**

Injection is guarded against by quoting shell variables, and data arriving on stdin should be validated and sanitized before a hook script uses it. Scripts are best referenced by absolute path. Sensitive files, .env and credentials among them, should be kept out of a hook's processing. These recommendations for Claude Code hooks, which run shell commands with the user's permissions, come from the claude.com article on configuring hooks dated December 11, 2025.